Exponential compilation cost makes one kind of schema parameter especially expensive in Claude's structured outputs. On models numbered 5.5 or lower, such as Claude Fable 5.2, and on Claude Mythos Preview, a request may hold no more than 16 such parameters, summed over every strict schema it includes. A parameter falls in this class if it is written with a type array like `"type": ["string", "null"]` or with `anyOf`. The class is named parameters with union types.